Round after round of follow-up requests is a familiar pattern for anyone who prompts a chatbot: a response arrives, the user adds one more requirement, and the cycle repeats. Moving more of that exchange to the beginning, before Claude starts working, is the trade offered by Claude Cowork. The cost is real, since writing a Cowork prompt does demand more effort upfront than prompting a chatbot.